**Is removing a file enough to clash with an edit elsewhere?**

It is. Suppose an agent deletes a memory file in its sandbox while another session's update to that same memory reaches the store, both after the worker's previous sync. Each side now differs from what was last synced, because removal is treated as one kind of change. Claude Managed Agents (beta) calls this situation, in self-hosted sandboxes, a conflict: the term applies whenever the store's copy and the sandbox's copy of one memory have both changed since the previous sync.